Marcus, a founder who still runs most sales calls himself, has transcript exports scattered across his downloads, last quarter's themes write-up somewhere else, and a document listing the theme names his team prefers. He isn't sure how to hand all of this to Claude Cowork.

A single working folder is the answer. He drags the transcript exports, the prior themes brief and his theme taxonomy (that list of theme names) into one folder on his machine, such as `Calls / 2026-Q1`, and points Cowork at it. The earlier brief and the taxonomy are included only if he has them. Cowork reads every transcript in place, covering the full quarter in one pass, and writes the new themes brief back to the same folder. Because the brief sits next to its source files, he can trace a finding to the calls behind it.